Step 4 of Anthropic's clinical-trial-protocol skill (anthropics/healthcare repository) draws on two earlier parts of the protocol to prepare its sample size calculation. From Section 3 (Objectives and Endpoints), Claude is told to take the primary endpoint description. From Section 4 (Study Design), it is to determine two things: whether the study is a randomized controlled trial (RCT) or single-arm, and whether it uses a superiority or a non-inferiority design.